# Five Decisions, Five Controls: Comparing Inputs in a Concept-Map Playground

The concept-map template belongs to the playground skill in Anthropic's Playground plugin, kept in the GitHub repository anthropics/claude-plugins-official. It describes an interactive HTML page where concepts are nodes on a canvas and relationships are edges between them. The template matches each decision that the user makes to a particular kind of control.

| Decision | Control | Example |
|---|---|---|
| Knowledge level per node | Click-to-cycle button in the sidebar list | Know → Fuzzy → Unknown |
| Connection type | Selector used before drawing | calls, depends on, contains, reads from |
| Node arrangement | Dragging on the canvas | Spatial layout reflects the mental model |
| Which nodes to include | Toggle or checkbox per node | Hiding or showing concepts |
| Actions | Buttons | Auto-layout (force-directed), clear edges, reset |

Two of these controls attach labels, and they work differently. A knowledge level belongs to one node and changes with each click of that node's button. A connection type belongs to an edge, and the user picks it before the edge is drawn.

Node positions can also come about in two ways. Dragging lets the user place nodes by hand to match how they picture the subject. The auto-layout button instead runs a force-directed layout, which the template describes as a simple spring simulation. It applies repulsion between all pairs of nodes and attraction along edges, and repeats for 100-200 iterations with damping.